**Choosing sign-in settings for a Claude custom connector**

A custom connector connects Claude to a remote MCP (Model Context Protocol) server by URL. The form offers the same sign-in choices to a Pro or Max user adding a personal connector and to an Owner adding one for a Team or Enterprise organization. Claude detects a Sign-in method, but you should check it and change it when the server needs something else.

*Which method?* The options are "OAuth," "API key," and "No sign-in." Pick the one the server requires.

*With "OAuth,"* the next choice is how Claude identifies itself to the server: "Claude's OAuth client (CIMD)," "Automatic registration (DCR)," or "Your own OAuth client." The third is for one case only, when the server's documentation says it requires a client that you register yourself. If some of the server's tools need no account, turn on "Sign in when needed" in the three-dot menu under Other options, and those tools work right away.

*With "API key,"* paste the key and match the Send as setting to what the server expects:

| The server expects | Choose | Note |
|---|---|---|
| A Bearer prefix | "Authorization: Bearer" | "Bearer" is added for you |
| Another prefix, such as Basic | "Authorization (no prefix)" | Include the prefix yourself |
| A header that isn't listed | "Custom header" | The name must be approved |

An unapproved header name produces an error when you click "Add." Contact Support to request approval for that name.